**Q: Claude for Government won't let me remove a tenant admin even though I'm still on the list myself. I thought only the very last admin was protected?**

That is one of two "last administrator" safeguards. Claude for Government never lets you remove the last remaining tenant administrator, which protects the tenant from losing all administrative access.

The second applies once single sign-on is connected: you can't remove the last tenant administrator whose address is at a verified domain. So the list can hold more than one name and still block a removal. If single sign-on is connected and the person you're removing is the only administrator with a verified-domain address, add another tenant administrator whose address is at a verified domain, then remove the first one.